Enterprise Frontier Safeguards zero data retention (EFS ZDR) can be offered by a company to its eligible customers inside the products it builds on the Claude Platform. When Anthropic announced the public beta on December 17, 2026, it gave four examples of such products: a coding agent, an analytics tool, a contract review tool for legal teams, and a research tool for financial teams.